How old can a test result be before a volunteer has to repeat it? A study coordinator keeps getting this question from site nurses, and the draft protocol is silent on it.

The clinical trial protocol template in the clinical-trial-protocol skill of the anthropics/healthcare GitHub repository covers the gap in Section 8.2, Safety and Other Assessments. It asks the writer to state the time frame before enrollment within which screening must be performed, and gives "within 28 days prior to enrollment" as an example. The writer also discusses the sequence of events during screening and any decision points about participant eligibility. If a separate screening protocol is developed, the text describes how it will be used to identify participants for this study. Any special conditions that must be achieved during enrollment and/or the initial administration of the study intervention, the product being tested, are discussed as well.